`asyncio.gather()` awaits a group of coroutines, handles their concurrency, and returns the results in order. In the async code review from the Claude Cookbook "Memory & context management with Claude Sonnet 4.6" (published May 22, 2025), Claude uses it in place of `asyncio.as_completed()` for a Python client that fetches many endpoints. Claude describes `gather()` as simpler and cleaner for this use case.

```python
tasks = [self.fetch_endpoint(session, endpoint) for endpoint in endpoints]
# gather() returns results in order and handles all concurrency
results = await asyncio.gather(*tasks)
```